"Demonstration over deliberation" is the Model Context Protocol (MCP) design principle that values working implementations over theoretical debates, and evidence from real usage over hypothetical arguments. Contributors are encouraged to prototype rather than design by committee. The principle comes with a concrete requirement: a Specification Enhancement Proposal (SEP) needs a working prototype before it can be accepted.